**Design note: the Instrument Data to Allotrope skill in a lab data pipeline**

*Goal.* Instrument results need to reach a laboratory information management system (LIMS), an electronic lab notebook (ELN) or a data lake. Claude's Instrument Data to Allotrope skill (`instrument-data-to-allotrope`) standardizes raw instrument files so that integration with those systems is easier.

*Parsing.* The skill works out the instrument type by auto-detection. Where it is applicable, the skill hands parsing to the allotropy library, which Benchling authored. A design should treat allotropy as conditional and not assume that it handles every input.

*Moving to production.* Converted data is not the skill's only product. It also generates Python parser code that can be exported. That code is there so data engineers can reliably replicate the conversion inside production pipelines. One workable split has a scientist convert a representative file with Claude and pass the exported Python to the engineer who maintains the pipeline.

*Target format.* The skill's standard outputs are Allotrope Simple Model (ASM) JSON and flattened 2D CSV. A team is not locked into them. Users can customize the skill so that it uses their own data schemas or file output formats in place of the Allotrope standard.

*Questions to settle first.*

- Should the destination system receive ASM JSON, flattened 2D CSV, or a format of the team's own?
- If it needs an in-house schema, who customizes the skill?
- Which data engineer takes ownership of the exported Python parser?